A team lead, Marcus, is wary of letting an AI assistant touch the billing service he is responsible for. He wants to see what the assistant intends to do and what it changes, and he does not want to open a separate tool to find out.

The Claude Code extension for VS Code fits, because reviewing happens in the editor: Marcus can look over both Claude's plans and Claude's edits right where his files are. He should know the starting behavior, though. By default on v2.1.283 or later, a conversation begins in auto mode, where Claude makes an edit without asking first. Since Marcus prefers to approve every edit before it happens, he switches the conversation to Manual mode and then asks for the change in the extension's chat panel.